New hires at a hardware retailer start using Claude Code before anyone assigns them to a group. Their systems administrator, Luis, asks which centrally managed settings these ungrouped people get and how he can change them.

When the organization's Claude Code managed settings are in `rbac_groups` mode, members who belong to no RBAC Group in `rbac_group_order` receive the default Claude Code managed settings. An RBAC Group is a group of the organization's members, and `rbac_group_order` is the organization's order of those groups. The Claude API's beta Organization endpoints expose the default on its own path:

```
GET  /v1/organizations/claude_code/managed_settings/rbac_group_default
POST /v1/organizations/claude_code/managed_settings/rbac_group_default
```

Luis uses `GET` to retrieve what the new hires receive. With `POST` he sets the default settings or replaces the existing ones, and `null` clears them.